**MCP, `environment_variable` and `authorization_token` credentials side by side**

Three credential kinds can appear in one Claude Managed Agents job, and each matches a different part of the config:

- **MCP credentials:** created in a vault with `vaults.credentials.create()`, for each MCP server that the agent declares.
- **`environment_variable` credentials:** for API keys that the job uses.
- **`authorization_token`:** supplied for each repo mount.

They are collected at session setup, once the agent and environment configs are settled. A job needs only the kinds that its design calls for.